**Q: I keep seeing F1, F2 and F3 in the StockPilot workshop output and can't tell what they mean. Could someone spell them out?**

They are three of the 12 eval tasks that StockPilot, a Code with Claude 2026 workshop, runs against its inventory agent, and each is paired with a business question.

F1 is the daily low-stock sweep: "Does the top-seller stockout get caught — in time?"

F2 is the promo reorder with forecast: "Can the buyer trust the recommendation?"

F3 is batch low-stock alerts: "What do 10 routine alerts cost us?"

On the baseline run of the original agent, the workshop says to expect F1 and F2 to fail and F3 to come back PASS-SLOW.